**Overriding a variable you can't unset in Claude Code**

When an unwanted variable reaches Claude Code from a shell profile outside your control, unsetting it may not be possible, and settings files offer no removal syntax. The workaround is an empty string under the `env` key. A typical case is an outdated provider variable, handled with `"CLAUDE_CODE_USE_VERTEX": ""`. Provider selection then proceeds as though the variable were absent. It isn't truly gone, though: the empty value is passed along to subprocesses.